Fearing repeat charges against Claude's allowance, the developer of a library-acquisitions agent wrote code that strips the librarian's long opening brief from every follow-up call to `claude-opus-5-6`. The trick loses context, and the problem it targets does not exist.

Under task budgets (beta, header `task-budgets-2026-03-13`), Claude gets an advisory token countdown for an agentic loop, and that countdown follows what Claude sees, with each message counted one time however often it is resent. Anthropic's worked example shows this over three requests. The client transmitted the original user message three times and the first assistant message twice, and each was counted once. In total, 19,000 of 100,000 tokens were spent.

The fix is to delete the stripping code, resend the full history, and configure the budget in Python without `remaining`, letting the server keep count:

```python
output_config = {"task_budget": {"type": "tokens", "total": 100000}}
```